Message threads moved conversation storage to the server for the Messages API, starting as a beta on November 2, 2026 with the `message-threads-2026-08-12` beta header. Because the API kept the conversation, each later request sent only the new messages. Long conversations and agent loops got smaller requests and a lower time to first token as a result. A thread did not last long: it expired 5 minutes after its last request and was deleted no more than 1 hour after its last use.